Wen bundled a month of changes to a hospital cafeteria ordering app into one enormous pull request. The automated review has been running longer than he expected, and he is tempted to assume it has stalled.

The README of Anthropic's Code Review Plugin covers this under the troubleshooting entry "Review takes too long", which describes agents being slow on large PRs. It says slowness is normal for large changes. The `/code-review` command runs its agents in parallel, and the README explains that 4 independent agents ensure thoroughness.

The remedy it suggests concerns the pull request itself: consider splitting large PRs into smaller ones. Wen can let the current run finish, or he can divide his month of work into several smaller pull requests and run `/code-review` on each.